Whether a `thinking` block from the Claude API carries readable text or an empty string in its `thinking` field comes down to one setting. Asking for `"summarized"` puts a summary there, and asking for `"omitted"` leaves nothing there. Either way the block goes back to the API when the conversation continues, including the empty version. The setting is `display`, a field inside the `thinking` request parameter, and it works with both the `"adaptive"` type and the `"enabled"` type, as in `thinking: {"type": "adaptive", "display": "summarized"}`.